A game studio's tools programmer wants Claude to read the studio's public patch notes site and sees an error message mentioning a "Bundle Domain". In the Claude Tag API (beta, Claude Enterprise organizations only), Bundle Domain is the name that the API reference and error messages use for a domain entry, a rule that allows or blocks web requests.

Adding one with `POST /domains` takes two objects, and both are required. `match` selects which requests the entry applies to. `action` says what happens to them: `{"type": "allow"}` makes an allow entry, and `{"type": "block"}` makes a block entry. For the patch notes site the body is:

```json
{
  "match": {"hosts": ["patchnotes.example.com"]},
  "action": {"type": "allow"}
}
```

Changing the action's type to `block` would turn the same match into a block entry.